**`wait` sharing a response with another tool call**

A `wait` call that arrives beside another tool call should not be held, meaning the application shouldn't leave it unanswered for a while. On the Claude Messages API, a single `user` message answers every call of a response, so a hold would delay the other tool's first result too. The rule in async tools isn't limited to custom tools. It also applies when the other call is a server tool call or an MCP connector call that has no result.